**Troubleshooting: train scores rise while held-out scores stay flat**

*Setting.* You are improving a Claude-powered app in rounds against a fixed eval (hill-climbing). The cases are divided into a train split, whose transcripts inform changes, and a held-out test split.

*Symptom.* Kept rounds improve train, but test barely moves, or the list of kept changes looks arbitrary.

*Cause 1: the patch memorized its examples.* Search the accepted diffs for nouns or phrases lifted from train cases. Copying them into the prompt is the quickest way to overfit: train improves and held-out cases gain nothing. Rewrite the change so that it describes how the app fails. A line about "the Lisbon itinerary request" captures failure content, while "confirm the dates before proposing an itinerary" captures failure behavior.

*Cause 2: the changes were too small to measure.* The noise floor is how far the score moves by chance. When a change's effect falls below it, the keep-or-revert outcome is mostly luck. Reserve rounds for changes the eval is able to detect. One exception applies: if the user requested a fix by name, it runs anyway, and that round's status message should say when you expect it to land inside the noise floor.

*A shortcut to refuse.* A flat test score makes it tempting to look up which test cases are stuck and target them. Doing so leaks the held-out signal. `trajectory/scores.tsv` records how each case has moved across rounds, and it must be filtered to train rows before anyone picks focus cases from it. Proposals must not mention test cases either.